**IP allowlisting and agents in cloud environments**

IP allowlisting (beta) governs your requests to covered endpoints. It does not govern the agents that run on Claude Managed Agents (beta). A session in a cloud environment has no address to put on the list, including a session that a scheduled deployment starts, and the environment's network still has to be limited. Do not count on the allowlist to contain an agent that holds a Claude API key or a Claude API access token. Keep both away from the agent, even in a vault.